`/grill-me` and `/tdd` are two of the skills in Matt Pocock's Skills, a plugin in the Claude marketplace.

```
/grill-me
/tdd
```

The `/grill-me` skill stress-tests a decision, in line with the plugin's practice of grilling sessions that test a developer's thinking before code is written. The `/tdd` skill runs test-driven development, which the plugin's listing describes as using red-green-refactor loops.